**Community connector: the default approval in the Claude directory**

Community connector is what an MCP connector submitted to the Claude directory is approved as by default. Anthropic scans each connector submission automatically and gives that approval, and the developer then publishes the connector. Some submissions also get a review from a person. Either the scan or a person can ask for changes or decline the listing.